There are two ways to reach the written answer inside a Claude API response in C#, and both unwrap the content block first. A loop can check each block and skip those that are not text, which is the job of `TryPickText`. Alternatively, `.Select(b => b.Value).OfType<TextBlock>()` with `System.Linq` filters the whole collection, because `.Value` exposes the block underneath.

```csharp
foreach (var block in response.Content)
{
    if (!block.TryPickText(out var text)) continue;
    Console.WriteLine(text.Text);
}
```